**A `401` when starting a Claude Code scheduled task over HTTP**

A `401` authentication error comes back when a script tries to start a Claude Code cloud scheduled task with a placeholder task ID or token. The fix is to use the actual Fire URL and token that were copied while adding the task's API trigger on the web. The token goes in the `Authorization` header as a bearer token, and the method is POST. The URL is the task's `/fire` endpoint, part of the research preview feature formerly named routines:

```text
https://api.anthropic.com/v1/claude_code/routines/<task ID>/fire
```